`system`, `description` and `metadata` are three optional fields on a Claude Managed Agents agent object. `system` is a string containing the system prompt. `description` is also a string, and it describes the agent. `metadata` is an object that stores arbitrary key-value pairs.

```json
{
  "name": "Release notes writer",
  "model": "claude-opus-5-6",
  "system": "You draft release notes from commit logs.",
  "description": "Drafts weekly release notes",
  "metadata": {"team": "docs"}
}
```